**Q: Claude Fable 5, Messages API, service tiers: supported combination or not?**

Supported. On the Claude API, service tiers are available through the Messages API on seven select models, and Claude Fable 5 is among them. The complete set, with model IDs:

* Claude Fable 5 (`claude-fable-5`)
* Claude Opus 4.8 (`claude-opus-4-8`)
* Claude Opus 4.7 (`claude-opus-4-7`)
* Claude Opus 4.6 (`claude-opus-4-6`)
* Claude Opus 4.5 (`claude-opus-4-5-20251101`)
* Claude Sonnet 4.6 (`claude-sonnet-4-6`)
* Claude Haiku 4.5 (`claude-haiku-4-5-20251001`)

Model support alone doesn't get a request prioritized. Priority Tier, the service tier whose requests are handled ahead of all others, also needs a capacity commitment tied to a specific model version. Service tiers are legacy, and Anthropic no longer sells those commitments.